`simple-commands.md` is an examples file in the command-development skill of the plugin-dev plugin, kept in the GitHub repository anthropics/claude-plugins-official. It collects basic Claude Code slash command patterns for common use cases, such as code review, running tests and deployment. Each example is a Markdown file placed in `.claude/commands/`, and the user invokes it by typing a slash followed by the file name without its extension. The file `.claude/commands/review.md`, for instance, is run like this:

```
> /review
```